# JSON operational logs from the Claude apps gateway

Some log collectors take a line's level from a field. To serve them, the Claude apps gateway can write its operational log lines as JSON with three fields: `severity`, `time` and `message`. The option has existed since the Claude Code 2.1.319 release on November 6, 2026, and it is turned on like this:

```
CLAUDE_GATEWAY_LOG_FORMAT=json
```